Proactive meeting scheduling, prospect research ahead of calls and AI-powered role-play for practicing objection handling were the next capabilities that one Claude-based sales platform was moving into. The goal was autonomous agents that take part in workflows and do not stop at analysis. Anthropic's case study reports this expansion at Attention, whose VP of Growth, Stewart White, called Anthropic a core infrastructure partner in the company's mission to automate the sales stack.